**The repository history and the report disagree**

A mapping company's tooling engineer compares two records of the same week. The team's repository shows plenty of work done with Claude Code, while the Claude Enterprise Analytics API user-activity data shows no lines added, no commits and only a few pull requests.

The company uses customer-managed encryption keys (CMEK), and that explains the mismatch. For such organizations, Anthropic omits some details of Claude Code and Cowork use from its usage analytics to protect their data. Inside `claude_code_metrics.core_metrics`, `lines_of_code` (lines added and removed) and `commit_count` can be zero, and `pull_request_count` can fall short of the true number of pull requests.

A zero here is no evidence that Claude Code sat idle. The engineer removes all three fields from the usage comparison, since under CMEK they should not serve as a measure of Claude Code or Cowork use.